Agent skills, available in the Claude Managed Agents beta, are reusable bundles of files that carry domain knowledge: the workflows to follow, the context to know, and the best practices to apply. With them, an agent built for general work becomes a specialist in that domain. The expertise has a price in the session's context window. Each added skill places instructions and metadata there so the model can use it, and that cost is modest per skill.